Three Sonnet models share `high` as their default effort, the setting that controls how many tokens Claude spends: Claude Sonnet 5.5 on the Claude API, Claude Sonnet 5 on the Claude API and Claude Code, and Claude Sonnet 4.6. Claude Sonnet 4.6 is the case where default and recommendation differ, because `medium` is recommended. Pass the level explicitly to avoid unexpected latency, as in this Python SDK request:

```python
import anthropic

client = anthropic.Anthropic()

response = client.messages.create(
    model="claude-sonnet-4-6",
    max_tokens=4096,
    messages=[{"role": "user", "content": "Write a function that merges two sorted lists"}],
    output_config={"effort": "medium"},
)
```